To hand request headers to Anthropic's webhook helper, turn them into a plain map of strings first. A fetch `Headers` object is the wrong type, and the setup guide for the Slack × Claude Managed Agents bridge in anthropics/claude-quickstarts lists this among the gotchas that cost debugging time. The conversion it recommends is:

```ts
Object.fromEntries(req.headers)
```

The result is the `Record<string, string>` expected by `client.beta.webhooks.unwrap(body, {headers})`.